Short clips that users send from Claude to a video-review connector arrive without trouble, but big ones fail. The backend developer finds that her signed storage links expire after five minutes.

Five minutes is too short for Claude's file transfers, which use the experimental MCP extension `io.modelcontextprotocol/files`. In an upload, the MCP server answers Claude's first tool call with an upload target, a URL that Anthropic's servers send the bytes to. That URL should stay valid for at least 20 minutes after the server returns it. If the server returns several targets in one upload request, the URLs should stay valid for at least 75 minutes. A large file can reach the storage that late.

She sets 20 minutes for single clips and 75 minutes for batches. Each link must still stop working before `requestState`, the string that matches the second call to the first, expires.